**Q: What's the minimum edit to get a Claude Sonnet 4.6 request off the deprecated thinking budget?**

Three changes move a Messages API request from extended thinking, the fixed-budget mode, to adaptive thinking. Delete `budget_tokens`, change the `thinking` type from `"enabled"` to `"adaptive"`, and choose an effort level. In the Python SDK, the `thinking` argument changes like this:

```python
# before
thinking={"type": "enabled", "budget_tokens": 10000}

# after
thinking={"type": "adaptive"}
```

Effort then becomes your control over depth and cost. Don't treat the switch as a pure rename, because some behavior changes with the migration.